Claude Enterprise includes several features that Claude Desktop on third-party (3P), the mode that routes inference through an organization's configured provider, does not have: mobile and claude.ai web-based access, sessions in Anthropic's cloud, sharing between users, voice mode and Claude Tag. Claude Security is part of Claude Enterprise too, while on 3P it is available only as a plugin in the Code tab. These are enduring differences. Anthropic doesn't have the technical ability to bring the features to 3P, given its local and third-party architecture.